**Q: Isn't a Cowork project just a folder with a label on it? What does it actually hold?**

It holds more than files. Every classic project in Claude Cowork has four things of its own:

- **Instructions:** tone, formatting, or rules that guide how Claude works on all of the project's tasks.
- **Scheduled tasks:** recurring tasks specific to that project.
- **Context:** material for Claude to reference, which you supply by adding a local folder, linking a chat project, or pasting a URL.
- **Memory:** context that Claude remembers from your work in the project.

For a newsletter project, for example, you could put your formatting rules in the instructions, add your drafts folder as context, and set up a recurring task for each issue.